# Questions and Answers: Joining a Zoom Video SDK Session from React Native

These answers describe the session join example in the Zoom plugin, a partner-built Claude plugin for Zoom integrations in the anthropics/knowledge-work-plugins GitHub repository. The example belongs to the plugin's Video SDK React Native skill.

**Who signs the token?**
The backend does. The token is a Video SDK JWT (JSON Web Token), and signing it opens the flow.

**Where does the app put the JWT?**
It goes in the `token` field of the join config, the object that the app hands to `zoom.joinSession`. In the example that line reads `token: '<VIDEO_SDK_JWT>'`, with a placeholder standing in for the real value.

**In what order do things happen?**
There are four steps. First the backend signs the Video SDK JWT, next the app builds its join config, then the app calls `joinSession`, and finally the UI state is driven by event callbacks.

**How are audio and video set?**
Each has its own nested object inside the join config:

```ts
audioOptions: { connect: true, mute: false },
videoOptions: { localVideoOn: true },
```

The audio object carries two flags, `connect` set to `true` and `mute` set to `false`. The video object carries one, `localVideoOn`, set to `true`.

**What unit does the idle timeout use?**
Minutes. The session idle timeout is passed through `sessionIdleTimeoutMins`, and the plugin's example writes `sessionIdleTimeoutMins: 40`, which is a 40-minute timeout.

**What updates the interface once the call is made?**
Event callbacks. In this pattern they drive the UI state after `joinSession` has been called.